**Q: Zoom Meeting SDK on macOS: which variable says what meeting to join, and where does the value come from?**

Use `ZOOM_MEETING_NUMBER`. In the Zoom plugin for Claude, found in Anthropic's knowledge-work-plugins repository, the macOS Meeting SDK environment variables reference describes it as the meeting identifier and lists it as needed for "Join/start", so it applies both when joining a meeting and when starting one.

Three places are given for finding the number: the Zoom invite, the Zoom web portal, or the Meetings API.